**Do the Cox executives behind the AI rollout use Claude themselves, day to day?**

Both said they do, in Anthropic's Q&A of June 25, 2026. Eric Pace, Head of AI at Cox Communications, said he uses Claude Code for pretty much everything and had started using Cowork, the Claude product for non-technical knowledge work, for long-running research tasks. He also mentioned building a personal-brand engine in Cowork. President Mark Greatrex said he tries to model behavior, starting with curiosity, and uses Claude all the time as his thought partner. By his account, it broadens his field of view and makes him "a lot more creative, and a heck of a lot more productive."